Lucía teaches a programming course and has a small Claude Code plugin in a folder named `my-first-plugin`. She plans to hand out more plugins over the term from one catalog, but she isn't sure which folders to make or where her existing plugin should go.

What she is building is a Claude Code plugin marketplace: a directory holding a `.claude-plugin/marketplace.json` file plus the plugins it lists. She opens her shell in the directory where she wants `my-marketplace/` created and runs two commands:

```bash
mkdir -p my-marketplace/.claude-plugin my-marketplace/plugins
cp -r my-first-plugin my-marketplace/plugins/
```

The first creates the `.claude-plugin/` folder, where `marketplace.json` will be saved, and the `plugins/` folder. The second copies her plugin in under `plugins/`. Someone whose plugin has a different directory substitutes it wherever `my-first-plugin` appears.